# Four misreadings of streaming on the Claude API, corrected

**"Once streaming is on, the user sees output right away."** Streaming sends a response as it is produced, but a Claude model that thinks before answering can leave the first seconds of that stream with nothing to show. What flows during the thinking phase is decided separately, by the `display` field on the thinking configuration. Its values and defaults depend on the model, so confirm them in Anthropic's thinking documentation.

**"Hiding the thinking skips it."** One `display` choice streams nothing readable while the model thinks. The model still does all of its thinking under that choice. The possible gain is narrower: the final text that follows the thinking can start sooner.

**"A tool input that streams early is ready to execute."** Eager input streaming, documented as fine-grained tool streaming, works on user-defined tools (the tools an application defines itself). It lets the interface show a long input while Claude is still writing it. That input can arrive as invalid JSON, and the application must handle the invalid case before it runs the tool. Whatever appears early should be limited to actions that can be undone.

**"These are cosmetic settings, so quality testing is unnecessary."** It is true that streaming, thinking display and eager input streaming affect how long the wait feels more than how long it is. That does not excuse them from the eval, the quality test that a team runs on its own tasks before accepting a latency change. Each of the three gets the same eval run as a change to the prompt, the agent loop or the model.